Which GitHub repository or Google Drive file does a Claude chat sync source point to? The Claude Compliance API activity feed can answer with a short identifier whose format depends on the provider: GitHub resources take the form `owner/repo`, while a Google Drive resource is given as a file ID. The identifier sits in `resource_descriptor`, which may be absent or null. Look for it on `claude_chat_sync_source_created` entries, logged when a source is connected, and on `claude_chat_sync_source_updated` entries, where the value reflects the resource as it stands once the update is made.

```json
{
  "type": "claude_chat_sync_source_created",
  "provider": "github",
  "resource_descriptor": "owner/repo"
}
```